Claude Managed Agents for Amazon Bedrock, an AWS-operated service for building and running long-running agents, works under the AWS governance controls that a team already uses. Anthropic names two of those controls: IAM, which manages agent access, and CloudTrail, which logs activity. The service was in public preview when Anthropic announced it at AWS re:Invent.